**Q: Would message threads work on Claude Models on Google Cloud (Google managed) if I dropped the resumption beta header? I suspect the two features conflict. Model is `claude-fable-5`.**

Removing the header changes nothing here. Message threads are not available on Claude Models on Google Cloud (Google managed), whether Resumable Messages is enabled or disabled. The general Resumable Messages rules list `thread` among the fields a resuming request can change, but that doesn't make threads available on this platform. Amazon Bedrock (`bedrock-mantle` and `bedrock-runtime`) has the same restriction.

Resumable Messages, which lets a later request continue a paused turn with a resumption token, is supported in beta on the Google managed platform. You can keep sending `resumption-2026-10-08` and design the integration without threads.